**Q: Which beta header goes on a call that creates or edits a Claude Managed Agents memory store? My HTTP wrapper already stamps `managed-agents-2026-04-01` on everything, so can I just append another?**

Memory store requests take `agent-memory-2026-07-22`, and appending it will break them. A memory store call carrying both `agent-memory-2026-07-22` and `managed-agents-2026-04-01` returns a `400` error.

Since your wrapper sets beta headers explicitly, make it swap: on memory store calls, replace `managed-agents-2026-04-01` with `agent-memory-2026-07-22`. Leave session endpoints on `managed-agents-2026-04-01`, including the call that attaches a store to a session.

Amazon Bedrock is the exception. Memory store requests there use `managed-agents-2026-04-01`, and `agent-memory-2026-07-22` should not be sent.